**Q: I assume I need an Anthropic API key before the commerce-agents entertainment demo will show me anything at all. Is that so?**

No, only chat needs the key. In the ACME Tickets entertainment demo of anthropics/commerce-agents, you can browse the catalog and use the merchant portal's widgets without one. To talk to the agents in chat, you have to supply `ANTHROPIC_API_KEY`, and there are two places it can come from: the `.env` file at the root of the repository, or the environment. So a first look at the shows and the portal's widgets works with no key, and you add the key when you want to try the chat prompts.